**I'm sketching the backend interface for the Claude for commerce shopping agent and can't find the method that charges the card. Did I miss it?**

No such method exists. The shopping agent, the customer-facing half of the open-source Claude for commerce blueprint, reaches your systems through one backend interface, and no method on it places an order or moves money. You implement that interface yourself over six kinds of services: catalog, cart, preferences, order, policy, and fulfillment. The order service is there so the agent can answer order questions. The merchant agent, which supports the people running the store, doesn't share this interface. It has its own, which connects to analytics, catalog, inventory, pricing, and campaign systems.